**Q: I only need to show which Zoom roles exist and who is in each one, with no edits. `role:read:admin` should be enough for that, shouldn't it?**

Yes, that classic OAuth scope matches the job. `role:read:admin` is described as "View all user roles", and it is associated with three read APIs: List roles, List members in a role and Get role information. List roles shows which roles exist, and List members in a role shows who belongs to one. Creating, updating, deleting, assigning and unassigning roles are not on its list; the Zoom plugin's classic scopes reference (`oauth` skill, anthropics/knowledge-work-plugins) puts those under `role:write:admin` and `role:master`.